**Our client list mixes freelancers and whole agencies, and we have no app of our own. Do Claude user profiles fit a reseller like that?**

I assumed they were built for consumer apps with individual logins.

**Answer:** They fit. Claude Platform user profiles are meant for any company that offers Claude in a product or service to people outside the company, and that includes resellers, gateways and routers.

A profile stands for one "end customer", meaning a customer who uses Claude through your product or platform. That customer can be a single person or an entire company, so a freelancer and an agency can each be represented by a profile. Their requests reach Anthropic under your organization, and the profile is what lets Anthropic tell them apart from your requests and from each other's.